**Card JSON and Refresh in the MCP Inspector**

**Card JSON** and **Refresh** are two controls in the **Server Card** section of the MCP Inspector web client's **Connection Info**, shown for Streamable HTTP and SSE connections since version 2.21.0. **Card JSON** opens the raw Server Card, the static JSON document that describes the remote MCP server. **Refresh** revalidates it. The Inspector holds each card in an in-memory cache for the card's `max-age` and revalidates with the `If-None-Match` header. It never polls for cards.